An email-sorting service uses Claude Sonnet 4.6 on Claude API version `2023-06-01` with `temperature` 0.2 and `top_k` 40. It works until the developer turns on thinking for tricky messages, and then those calls return 400 errors.

On this version, four models have sampling rules that depend on thinking: Claude Opus 4.6, Sonnet 4.6, Opus 4.5 and Haiku 4.5. Without thinking, they take `temperature` from 0 to 1, `top_p` from 0 to 1, and `top_k` of 0 or more. With thinking, `temperature` may only be 1, `top_p` must fall in 0.95–1, and `top_k` is not accepted. Values outside these ranges return a 400 error.

The thinking path should remove `top_k` and either omit `temperature` or set it to 1:

```json
{"thinking": {"type": "adaptive"}, "temperature": 1}
```